**Allowlist for search, denylist for fetch, same agent. Possible in Claude Managed Agents?**

Yes. In Claude Managed Agents (beta header `managed-agents-2026-04-01`), `web_search` and `web_fetch` each have a separate entry in the agent toolset's `configs`, and each entry carries a list of its own. An entry takes one of two kinds: `allowed_domains` names the only hosts that the tool can reach, and `blocked_domains` names hosts that it can never reach. Pick one kind per entry, not both. A Python `configs` value for your case:

```python
"configs": [
    {"name": "web_search", "allowed_domains": ["arxiv.org"]},
    {"name": "web_fetch", "blocked_domains": ["ads.example.com"]},
]
```

Here search is confined to `arxiv.org`, while fetch is barred from `ads.example.com`.